Halfway through a streamed answer, the model writing it can change. This happens on the Claude API when a safety classifier refuses the request, the request carried the `fallbacks` field, and an eligible fallback model exists to take over. Non-streaming calls get the same kind of retry, so neither mode is shut out. One exception applies to the tool runner: it works with `fallbacks` when not streaming, but a stream can fail after a fallback. The mechanism is called server-side fallback, and it is in beta (`server-side-fallback-2026-07-01`).